Among its linking best practices, the /kb-article skill in Anthropic's customer-support plugin recommends relative links whenever one knowledge base article points to another in the same knowledge base. The reason it gives is durability: relative links survive restructuring better than absolute URLs do. The skill drafts publish-ready articles from resolved support issues, common questions or documented workarounds.